**When the Claude API rejects a request's format or content**

If something is wrong with how a request is structured or with what it contains, the Claude API answers with status 400 and the error type `invalid_request_error`. Code that reads the error type shouldn't assume the status was 400, though. A different 4XX status, one without an assigned type of its own, might carry that same `invalid_request_error` value.